Priya manages her engineering firm's Claude Enterprise organization but has no admin rights in Microsoft. She knows which tools lack approval and was about to type out a list for the IT team.

The Microsoft 365 connector's permission check, on Team and Enterprise plans, writes that request for her. After **Test permissions** and her tool choices in **Fix tool permissions**, she selects **Copy link** and sends the copied message to her Microsoft administrator. Someone who is a Microsoft administrator would instead select **Continue to Microsoft Entra** and accept the permissions there. Either choice also saves the limits set on the tools.

An approval can take a few minutes to show in Claude. Once IT replies, Priya confirms it by selecting **Test permissions** again.